Someone who keeps a schedule and tasks in BusyCal on a Mac, and wants Claude to manage them, can find a plugin for that in the Claude marketplace. It covers four areas: calendars, events, tasks and availability. The plugin carries the same name as the app it works through, BusyCal, and its marketplace page is claude.com/marketplace/plugins/busycal, where it can be added to Claude.